Halfway through a large migration for the platform team, Aisha finds her Claude Code work stopped by a spending cap. The platform team's cap is generous, but she also belongs to the data team, whose cap is small.

Her company's Claude apps gateway on AWS lets her bill either team by starting sessions on `platform-claude-opus-4-8` or `data-claude-opus-4-8`, ids that map to each team's Bedrock application inference profile. In the gateway's spend limits, though, she has a single total and a single cap per period no matter which id she picks, and by default the cap is the lowest among her groups. The data team's figure therefore limits her platform work too. The remedy belongs to the administrator, who sets a per-user cap for Aisha so that one team's lower cap does not stop her work for the other.